**Why `orgPluginSettings` may not apply to a plugin's MCP server**

A plugin's MCP server in Claude Desktop on 3P (third-party) can ignore `orgPluginSettings` when it shares a URL or name with a server the organization pushes. In that case the matching entry decides its policy, and an absent `toolPolicy` generally doesn't change that. The exceptions are built-in entries using `server`, which take over only with a `toolPolicy`, and local entries, which do so only where a `command` is present. The matching entries are found in `managedMcpServers`.